To find out whether your own encryption key applies to webhook registrations, look at a single workspace. Organization webhook endpoints, a beta feature of the Claude API, are stored in the organization's default workspace, and a customer-managed encryption key on that workspace is the one Anthropic uses for them. Its coverage is limited to the signing secret (used to verify deliveries), the `name`, and the `description`. Fields outside that set, such as the endpoint's `url`, don't come under your key.